Always allow, Needs approval and Blocked are the three settings for a connector's write and delete tools in Claude Enterprise. A connector gives Claude access to another application, and each of its write and delete tools is set to one of these values. Setting them to Blocked holds the connector read-only. This is how the access depth, read-only or read-write, appears in the product for connectors that offer the choice.